**`BetaSystemMessageOutputConfig`**

`BetaSystemMessageOutputConfig` is the per-message output configuration that the Claude beta Messages API allows on an input message with `role:"system"`. Its fields apply per turn. The `format` setting remains top-level only and does not belong in this object. An empty `{}` is accepted when the message carries content, while a message that has neither content nor `output_config` fields is rejected.